"We use Claude on Google Cloud" is how two sister teams at a sports-statistics company describe their match-commentary tools. Yet only one team can pull records of Anthropic staff viewing its content, and the other suspects a setup mistake.

The difference is who operates the platform. Access Transparency records human access by Anthropic personnel as `anthropic_access` events, and it treats the two Google Cloud offerings differently:

- **Claude Models on Google Cloud (Anthropic managed)** is covered. Its events are generated within the Compliance API and are read with Google Cloud credentials.
- **Claude Models on Google Cloud (Google managed)** is partner-operated and is not covered. Customers there refer to that platform's transparency controls.

The second team checks its deployment and finds the Google managed offering, which explains the absence of events. The first team is on the Anthropic managed offering and keeps reading the Compliance API with its Google Cloud credentials.